Right after switching his tutoring app to a newer Opus model, a solo developer named Hassan noticed a warning he had never seen before. His Java code still turned on Claude's reasoning the same way it always had, with thinking set to enabled.

The warning came with Anthropic Java SDK 2.13.0, released 2026-02-05. That version brought Claude Opus 4.6 and adaptive thinking to the SDK, among other features, and it added a warning for thinking-enabled usage on the new model. Hassan's combination of Claude Opus 4.6 and thinking enabled is the case that the warning was written for. Version 2.13.0 is also the first release of the Java SDK with support for Claude Opus 4.6 and for adaptive thinking, so both are available to him there.